A developer of a home-appliance support bot notices that responses look bulky. Beside each short answer sit long paragraphs from the manuals he supplied. He worries those repeated paragraphs inflate his output token count and considers turning off source attribution.

Those paragraphs are the `cited_text` field, and they are excluded from that count. His bot sends manual pages to the Claude Messages API as `search_result` blocks, which are text labeled with a source and title, and sets `"citations": {"enabled": true}`. Each resulting `search_result_location` citation includes `cited_text`, the full text of the blocks being cited. That field is not counted toward output tokens.

He can leave citations on and show the manual excerpt beside the answer. If the excerpts are too long for his interface, splitting each manual page into smaller text blocks produces shorter ones, because whole blocks are what get cited.